**Customizing how one model appears in the Claude Desktop on 3P picker**

To adjust how the picker in Claude Desktop on third-party (3P) presents a model, an administrator writes that model as an object and not as a plain ID string. The object puts the ID in `name` and can add any of five optional fields: `labelOverride`, `supports1m`, `prefer1m`, `behavesAs`, and `supportsFastMode`. A string is enough when none is needed. Either form goes in the `inferenceModels` list, and `my-gateway-alias` below is a placeholder ID:

```json
{
  "inferenceModels": [
    { "name": "my-gateway-alias", "labelOverride": "Team model" }
  ]
}
```